**Clicked Create key in the Claude Console and got a screen suggesting other ways to connect instead of a key form. I'm an org "user" with Workspace Admin on one workspace. How do I get through?**

Click **Somewhere else** in that dialog, then set **Scope** to the workspace where you're a Workspace Admin. The full path starts on the API keys page (`platform.claude.com/keys/api-keys`) with **Create key**.

The scope matters because your permission comes from the workspace role. Workspace Developer, Workspace Limited Developer, and Workspace Admin each allow two kinds of Developer API key in that workspace: a personal key scoped to it, and a legacy workspace key. For a new integration, choose the personal key by setting **Linked account** to yourself. Organization-scoped personal keys are for organization developers and admins.